Authentication and retries are already handled by an Anthropic PHP SDK client, so rebuilding them just to post to an undocumented path is avoidable work. The SDK lets you name the HTTP method and path yourself, add query values, headers and a body as arrays, and keep those client features along with the others. The call that does this is `$client->request()`.

```php
$client = new Client();

$result = $client->request(
    method: 'post',
    path: '/undocumented/endpoint',
    query: ['dog' => 'woof'],
    headers: ['useful-header' => 'interesting-value'],
    body: ['hello' => 'world']
);
```